The marketing head of a hotel group is tired of hiring one vendor for data plumbing, another for analytics software, and a third for automation. He asks whether any firm sells all three as one engagement.

JAKALA, a Milan-based data and AI company whose clients include luxury hospitality, describes its flagship offering in those terms. The offering is called the AI Factory, an integrated delivery model that combines proprietary data infrastructure, in-house AI products, and production agents into a single governed engagement. According to Anthropic's case study of JAKALA, Claude is the reasoning engine of the AI Factory. It works in two places: across 3,000+ employee seats inside JAKALA, and inside the production agents that JAKALA deploys in client environments.